The servers at a drone-surveying firm were set up by different people, and the one running Keycloak was never compared with the others. Now a tool call that ought to succeed shows an `answer` of `invalid_client` in the session's deployment log. The caller is a map-export agent in the firm's self-hosted Claude Managed Agents deployment, and the Keycloak realm is meant to accept the workload authorization grants that the deployment signs.

Clock difference can be the cause. The clocks on Keycloak and on the deployment's servers must differ by less than 30 seconds. The same possibility applies when a call that must work gets an `answer` of `invalid_grant`.

The condition is that the call was supposed to succeed. In the test that deliberately changes the **Custom audience mapping** value, `invalid_grant` is the required result.